# Troubleshooting: a Claude Code plugin or one of its components is missing

**Symptom: the plugin loads, but a skill, agent, or hook is absent.**
Check where the file is saved. Every component type has a fixed directory under the plugin root, which is the directory you pass to `--plugin-dir`. A common mistake is saving components inside `.claude-plugin/`. That folder takes only `plugin.json`, and components placed there don't load. Directories for component types you don't use can be left out.

**Symptom: MCP servers defined in `~/.claude/.mcp.json` don't appear.**
A file at that path doesn't load. `~/.claude/` itself is not the plugin root. Put `.mcp.json` in the plugin's own directory.

**Symptom: the session started with `--plugin-url`, and the plugin isn't there.**
When the `.zip` archive can't be fetched or turns out to be invalid, Claude Code starts without the plugin. Open `/plugin` and look at the **Errors** tab, where the plugin load error is recorded.

**Symptom: you added or removed a subfolder in a folder of plugins, and nothing changed.**
This applies to interactive sessions started with `--plugin-dir` on a folder of plugins (v2.1.265 or later). Normally a new subfolder loads once its `.claude-plugin/plugin.json` manifest exists, and deleting a subfolder unloads its plugin. Check three things:

1. The manifest is in place.
2. The subfolder's name doesn't start with `.`.
3. The session message about the change. If applying it mid-conversation would invalidate the prompt cache, Claude Code holds it, and the message asks you to run `/reload-plugins`.